Slide decks at a film studio carry tags such as "Unreleased," and a developer wants to refuse those uploads to Claude without building a server that ingests 30 MB presentations.

Inference hooks, available to Claude Enterprise organizations, send items to the organization's own AI security server and wait for an allow or deny verdict. Their file checks, in beta, send a file frame describing each covered upload, and the server can decide from the file's Microsoft Purview sensitivity labels (MIP labels) alone. After the server has rules for file frames, an Owner or Primary owner turns on **Check files** and leaves **Send file content** off, its default. File frames then hold none of the file's bytes or text.

That guarantee covers file frames only. Prompt frames, sent while **Check prompts and tool calls** is on, can still carry text extracted from an allowed file.